**What type does my token-fetching closure return in the Anthropic Rust SDK? Just a string?**

It returns a result holding an `anthropic::credentials::AccessToken`. In the Rust SDK (in beta), `credentials()` on `ClientBuilder` takes an async function that fetches access tokens. Wrap the secret with `AccessToken::new(secret)`, and add `.expires_in(lifetime)` when you know how long it lasts; the lifetime is optional.

Here the `oauth2` crate's `exchange_client_credentials()` does the fetching. `oauth` is a configured `BasicClient`, `http` is a `reqwest` client, and `anyhow` handles errors:

```rust
let client = ClientBuilder::from_env()
    .base_url("https://gateway.example.com")
    .credentials(async move || {
        let request = oauth.exchange_client_credentials();
        let token = request.request_async(&http).await?;
        let access_token = AccessToken::new(token.access_token().secret());
        anyhow::Ok(match token.expires_in() {
            Some(lifetime) => access_token.expires_in(lifetime),
            None => access_token,
        })
    })
    .build()?;
```